"I don't want to run a server just to hide one secret," writes the author of a sheet-music annotation app for iPad and Mac. Her other idea, putting a Claude API key in the app itself, appeals even less.

App Attest removes both options from the design. An iOS or macOS app that uses it calls the Claude API directly from the device, ships no API key, and needs no proxy. Each installation uses Apple's App Attest service to prove that it is a genuine, unmodified build of the app she registered in the Claude Console. Anthropic then issues that device a short-lived access token, and usage is billed to her workspace.

She adopts it through the Claude for Foundation Models Swift package, a beta that requires the OS 27 betas and whose APIs might change. Requests must go to `api.anthropic.com`.